# Scoping a Claude API speed experiment around one suggestion: a dialogue

*Two engineers discuss a message from a teammate who wants to try a shorter prompt to reduce the wait on a Claude API workload.*

**Junior:** She asked about one thing. Should I still take her through a complete latency optimization procedure first?

**Senior:** No. She came with an idea, so test that idea before anything else. Putting the whole procedure in front of someone with a single suggestion is a known way for this work to go wrong, and so is steering her toward something different.

**Junior:** Suppose the prompt isn't where the seconds go.

**Senior:** Then measure it and let her see the figure. When the time is spent somewhere a shorter prompt can't reach, a number demonstrates that.

**Junior:** While reading the code I noticed other possible changes. Do I list them all?

**Senior:** List only the few that bear on what she decides next, and say plainly that you haven't tested them. A report can fail by never mentioning what wasn't tried, and it can fail just as well by piling up options that don't matter.

**Junior:** What shape should the reply take?

**Senior:** For one change, a short before-and-after, with the current setup and the shorter prompt timed in the same run on the same tasks. Don't call it a win unless the project's eval, its test of answer quality, shows that quality held. With no eval, label the timing "quality not checked".

**Junior:** And if she wants something to read?

**Senior:** Send her the published cookbook, "Latency optimization on the Claude API", at https://platform.claude.com/cookbook/latency-optimization-latency-optimization.